**"must have the setup template's trust policy"**

"must have the setup template's trust policy" is wording from **Test setup** messages about a role, shown for Enterprise Frontier Safeguards (EFS, beta) customer-owned storage. These messages accompany a first failed check that begins "Anthropic could not assume the verify role". The group can appear even when the bucket and roles were created exactly as described. Start by finding out two things: whether your IAM roles have fixed names, such as `anthropic-efs-ingest`, and whether this bucket has ever passed the test.